A developer building a tutoring app for high school physics streams Claude's answers, but students stare at an empty chat bubble while the model reasons through a hard problem. She has been cycling canned phrases like "Working on it..." and wants something that reflects what Claude is actually doing.

Thinking titles fit. A thinking title is a short status line saying what Claude is working on, and titles stream while it thinks. The feature is in beta and runs on select models, including `claude-sonnet-5-6` and `claude-opus-5-6`. Because it is a beta, every request that uses titles must carry the header `thinking-display-titles-2026-12-01`, not just the first one in a conversation. Asking for `"titles"` without it returns a 400 error. In the Python SDK she passes `betas=["thinking-display-titles-2026-12-01"]` to `client.beta.messages.stream`, along with `thinking={"type": "adaptive", "display": "titles"}`.